Marcus has bought lumber from the same sales rep for a decade, and his notes to her are blunt and friendly. He fears that a message written by an AI would read as if a stranger had sent it.

Anthropic's Small Business plugin deals with this in its inventory-planner skill. Before writing any vendor email, Claude is told to read the shared voice profile at this path:

```
../../../shared/voice-profile.md
```

The skill's reason is that these emails go out under the owner's name to people they have real relationships with, and a message that sounds like software damages that. Reading the profile comes first and the writing follows. The email to Marcus's rep also depends on his explicit yes, since the skill allows no vendor email without one.